**Respond automatically and Always awake**

**Respond automatically** is the default option of **How Claude participates**, the per-channel Claude Tag setting for when Claude replies in Slack. Under it, Claude may reply to a channel message that it judges warrants a reply. **Always awake** produces replies in the same way and adds one thing: Claude keeps reading the channel however quiet or busy the channel gets.